A `pattern` word labels the cause of a preserved-thinking break on the Claude API. Such a break occurs when a replayed `thinking` block fails the prefix check, which tests whether the conversation before the block is unchanged. The API's diagnosis header and the `prefix_diff.py` diff script share one vocabulary for these labels, so a result from either can be matched to the other. Every pattern is paired with a `kind`: `system_rerendered` goes with `system_changed`, while `tool_set_changed` and `tool_schema_changed` both go with `tools_changed`.